Dana runs a birdwatching publication on beehiiv with a member community and an audio show. Her Monday list has four items: remove a spammer, invite a guest expert, take down an episode uploaded twice, and put a group of readers on a mailing list.

The beehiiv connector in the Claude marketplace on claude.com links a beehiiv workspace to Claude, and its tool list, which names the actions the connector offers, has an entry matching each item. For communities there are `ban_community_member` and `create_community_invite`. For podcasts there are `delete_podcast_episode` and `delete_podcast_show`. For segments there is `add_segment_to_newsletter_list`.

The two podcast tools differ in their target. Judging by the names, one deletes an episode and the other deletes a show, so Dana's duplicate upload corresponds to `delete_podcast_episode`. She can set the connector up with the listing's "Add to Claude" button.